A slower, more expensive reply right after you step the effort level up or down in Claude Code can come from a prompt cache miss. This can happen when you press an effort shortcut in the prompt input (`Shift+Up` or `Ctrl+X =` to raise, `Shift+Down` or `Ctrl+X -` to lower), Claude Code asks **Change effort level?**, and you accept. The extra time and cost concern the next response from Claude.